**Q: I've been logging my lifts in Hevy for a while now, and I heard Claude can look over those past sessions and tell me what to work on. Did I understand that correctly?**

Yes. Hevy, the mobile app for tracking gym workouts, has a plugin in the Claude marketplace, and with Hevy in Claude you can have Claude analyse your workout history for personalised feedback. You ask in ordinary language. The Hevy listing gives this example: "Based on my past 20 workouts on Hevy, what tips can you give me to improve?" Analysis is one of two uses that the listing describes; the other is having Claude build routines and training programs and save them to your Hevy account.